**What `chats_count` reports when `is_coordinated` is `true`**

`chats_count` keeps its name across both kinds of project in the Claude Enterprise Compliance API, but its meaning shifts. A project in the new projects experience, marked by `is_coordinated` being `true`, contains remote sessions in which Claude runs the work, and it holds these instead of chats. For such a project, `chats_count` is the number of those sessions. The count goes up to 5,000.